**Can any MCP maintainer email the Linux Foundation's CRA steward to speed things up?**

No. When the Model Context Protocol (MCP) project escalates under the EU Cyber Resilience Act (CRA), a maintainer who learns of an actively exploited vulnerability or severe incident notifies a Core Maintainer or Lead Maintainer in `#security-disclosures` on Discord. That Core Maintainer or Lead Maintainer contacts the Linux Foundation CRA steward at steward@linuxfoundation.org and works with the steward from then on, so the project speaks to the steward with one voice. Other maintainers do not contact the steward directly. People who report a vulnerability must use a private advisory on the affected repository.